**Q: We're a GCC High tenant deploying the Claude Office add-in. I believe the redirect URIs stay the same as in commercial and only the portal and some settings change. Correct?**

A: Correct. The add-in is served from the same domain in every cloud, so `brk-multihub://pivot.claude.ai` and `https://pivot.claude.ai/msal-redirect.html` are unchanged. Apps don't replicate across Microsoft national clouds, however, so the claude-for-msft-365-install plugin has GCC High, DoD and 21Vianet tenants register their Entra app outside the commercial portal: at `portal.azure.us` for US Gov, or `portal.azure.cn` for 21Vianet. The add-in manifest also needs a `graph_cloud` value of `us-gov-high`, `us-gov-dod` or `china`, for example:

```
graph_cloud=us-gov-high
```